Every file that pulls in a Zoom Windows SDK header needs `uint32_t` defined first, because the SDK headers use that type without including its definition. This covers each `.h` file that includes SDK headers, plus `main.cpp` and any `.cpp` file that includes them directly. The Zoom plugin for Claude, in its guide "Common Build Errors and Solutions", solves this with one standard header, placed directly after the Windows header and ahead of the SDK includes:

```cpp
#include <windows.h>
#include <cstdint>
```